A Support deletion request for a user removed from a Claude Team or Enterprise organization comes from an Owner or Primary Owner and has three requirements. The requester contacts Anthropic Support from their own email address, includes the email address of the removed user, and confirms in writing that the user's account and data should be deleted. The resulting deletion is permanent and can't be undone.